To shrink the search index of a podcast transcript app, a developer wrote a script that scales and rounds each number in his vectors to fit in one byte. Now he has to maintain it, and he must decide whether the storage column should be signed.

His vectors are Voyage AI embeddings, used alongside Claude because Anthropic offers no embedding model. Supported Voyage AI models can return one-byte values directly, which replaces the script. This reduction in precision is called quantization and is chosen with the `output_dtype` parameter.

Setting it to `int8` returns each embedding as a list of 8-bit (1-byte) integers from -128 to 127. Setting it to `uint8` returns 8-bit integers from 0 to 255. A signed byte column matches `int8`, and an unsigned one matches `uint8`. Either takes a quarter of the space of the default 32-bit `float`.